**Q: My run of the clinical-trial-protocol-skill stopped after Step 4 and showed a menu. Did something go wrong, or is that planned?**

That pause is planned. Once Step 4 completes, the clinical-trial-protocol-skill from the anthropics/life-sciences repository tells Claude to display the Protocol Completion Menu and wait for your selection before proceeding. Claude is instructed to show the exact menu and not improvise or create alternative options. The top part reads:

```
✅ PROTOCOL COMPLETE: Protocol Draft Generated

Protocol Details:
  • Study Design: [Design from metadata]
  • Sample Size: [N subjects from metadata]
  • Primary Endpoint: [Endpoint from metadata]
  • Study Duration: [Duration from metadata]

Protocol file: waypoints/02_protocol_draft.md
File size: [Size in KB]
```

The design, sample size, endpoint and duration values come from the saved metadata.